**Q: Agent SDK vs. Claude Code: anything in common under the hood?**

Yes. The Claude Agent SDK and Claude Code share three underlying primitives: tools, sub-agents and hooks. In the terms of the Python Agent SDK, they work like this:

- A **tool** is a capability that the model chooses to call mid-turn.
- A **sub-agent** is a worker that the main agent spins up on demand. It has its own isolated context window, runs to completion and returns one answer.
- A **hook** is a callback that fires automatically on a lifecycle event, such as a prompt being submitted or a tool being about to run. The model doesn't see it.

Both products are built on those same three building blocks.